**Where the fault lies: your allowance or Anthropic's service**

The retryable errors of the Claude API fall into two groups, depending on whether the obstacle is the caller's allowance or the service itself.

HTTP 429 (`rate_limit_error`) belongs to the first group. The caller has gone past a per-minute limit on requests, input tokens or output tokens, has reached the monthly spend cap of its usage tier, or, when using Claude Opus 5.6 or Claude Sonnet 5.6, has consumed its organization's share of JSON output schema compilation time. The spend-cap case is the exception to retryability: attempts keep failing until access resumes.

HTTP 500 (`api_error`) belongs to the second group. Its two causes, a temporary service issue and a bug in API processing, are both on Anthropic's side. The developer resends with exponential backoff, lengthening the pause after each failure. If the 500s continue despite that, the next step is to check status.anthropic.com.

HTTP 529 (`overloaded_error`) is normally a service condition too. It signals high API demand or service capacity reached, and it is temporary and retryable.

One case crosses the line between the groups. On Amazon Bedrock and Vertex AI, exhausting schema compilation time on Claude Opus 5.6 or Claude Sonnet 5.6 arrives as a 529, not as the 429 that the Claude API returns. An application that sends JSON output schemas to those models on those platforms should therefore not assume that each 529 reflects general demand. Its own organization's share may be the cause.